Checking a role's permissions from a terminal takes a role ID and a key. The ID goes into the URL path, the key travels as a Bearer token in the `Authorization` header, and an `anthropic-version` header may be added, although it is not required.

```bash
curl https://api.anthropic.com/v1/organizations/rbac_roles/$RBAC_ROLE_ID/permissions \
    -H 'anthropic-version: 2026-10-21' \
    -H "Authorization: Bearer $ANTHROPIC_API_KEY"
```

This curl command calls the Claude API's List RBAC Role Permissions endpoint. It is a beta part of the RBAC Roles API, which organizations outside Claude Enterprise do not have.